**Several `ant` commands in one CI job**

*Chaining `ant beta:organization` commands with federation env vars. Do I really need a new JWT for every command?*

With the environment variable setup and a JWT that has a `jti` claim, yes. Workload identity federation, which exchanges your CI job's JWT for an Anthropic access token, accepts such a JWT once by default, and GitHub Actions tokens are of this kind. Each `ant` command is a new process, so variables like `ANTHROPIC_FEDERATION_RULE_ID` and `ANTHROPIC_IDENTITY_TOKEN_FILE` require a fresh JWT in the file before each one.

For a run of multiple `ant` CLI commands, such as a series of Admin API calls, use a federation profile in place of those variables. The profile saves the access token, so it carries over from one command to the next.